**Pasted my server's full URL into `routes` and config load failed**

*This is what I have. It's the URL I use everywhere else:*

```yaml
routes:
  tickets: http://10.1.2.3:9000/api
```

The `/api` suffix is the cause. Each upstream value in the MCP tunnel proxy's `routes` map must be exactly `scheme://host:port`, and a value that includes a path is rejected at config load with `invalid upstream (must be scheme://host:port)`. Remove the path and keep the port, which is mandatory:

```yaml
routes:
  tickets: http://10.1.2.3:9000
```

The path belongs on the incoming request, because the proxy forwards the request path to the upstream MCP server unchanged. A bare key such as `tickets` also needs `tunnel_domain` set. MCP tunnels on Claude Platform are in research preview.